It is the first week of January. The fall students at an immigration clinic have left, a new group is arriving, and a few matters are still open. The professor needs to close out the old term without losing the cases that continue.

The legal-clinic plugin in Anthropic's anthropics/claude-for-legal repository handles this as a new semester rollover, requested through `/legal-clinic:customize` or by saying "new semester". The customize skill gives Claude this explanation of what happens: "I'll archive the prior semester's active cases, carry forward matters you flag as continuing, and prompt the incoming students through `/ramp`."

The carry-forward depends on her: the matters that move into the new semester are the ones she flags as continuing. Claude confirms the change before writing it to the config.